# Deployment briefing: Claude structured outputs across platforms

Structured outputs constrain Claude to a schema, through JSON outputs (`output_config.format`) or strict tool use (`strict: true` on tools). A team choosing where to deploy needs to know where the feature exists, where streaming differs, and how content is retained.

Model choice doesn't limit access, since every model supports structured outputs through the Messages API at `/v1/messages`. Seven platforms offer them:

1. Claude API
2. Amazon Bedrock
3. Amazon Bedrock (bedrock-runtime)
4. Claude Platform on AWS
5. Claude Models on Google Cloud (Anthropic managed)
6. Claude Models on Google Cloud (Google managed)
7. Microsoft Foundry

Managed Agents is the exclusion: structured outputs are not available there.

Streaming of JSON outputs has a platform-specific difference. On Amazon Bedrock and on Claude Models on Google Cloud (Google managed), any long string can be delivered in a single piece. An interface that shows a long `description` field growing gradually should therefore accept the full text at once on those platforms. Two further cases come from the schema. Lists of strings or numbers can arrive whole, and so can strings that carry `pattern`, `format`, `enum` or `const`.

For retention, structured outputs hold a qualified eligibility for zero data retention (ZDR), and Covered Models are subject to restrictions. Prompts and Claude's responses aren't retained once the API response is delivered, with two exceptions. A model's own data retention requirements may apply, and retention may be needed for legal compliance or to combat misuse. The schema is treated separately and is cached for up to 24 hours since last use.